Letting `claude-opus-5-6` search the web through the Claude Messages API can take as little as two keys in the `tools` list. A minimal request leaves out the `description` and `input_schema` that a custom tool such as `get_weather` carries, and it sets `max_tokens=4096`. The entry's `name` is `web_search`, and its `type` is `web_search_20260209`. With the Anthropic Python SDK:

```python
search_tool = {"type": "web_search_20260209", "name": "web_search"}

client = anthropic.Anthropic()
response = client.messages.create(
    model="claude-opus-5-6",
    max_tokens=4096,
    tools=[search_tool],
    messages=[{"role": "user", "content": "What is the latest on the Mars rover?"}],
)
```